**Q: I assume the ib-check-deck terminology table has a formal synonym for every casual word. What's the banker's version of "basically" or "very"?**

It has none for those words. The IB Terminology Reference, in the ib-check-deck skill of the pitch-agent plugin (GitHub repository anthropics/financial-services), handles hedges and fillers in investment banking (IB) materials with an instruction and no substitute word. "Basically" is removed or clarified. "Really" and "very" are removed or quantified. "Kind of" and "sort of" are removed or made specific, and "pretty much" is removed or made precise. In each case the writer either deletes the word or states more exactly what it stood for.